**Streaming plus tool use in Go: any helper?**

*I want Claude to call my functions and still show output as it arrives. Does the Claude API Go SDK ship anything that covers both?*

Yes, the streaming tool runner, which is in beta. It builds each message from the stream and runs that message's tool calls for you, so you don't assemble messages or dispatch tools in your own code. It lives under `client.Beta.Messages`:

```go
runner := client.Beta.Messages.NewToolRunnerStreaming(tools, anthropic.BetaToolRunnerParams{BetaMessageNewParams: params, MaxIterations: 5})
```

Pass your tools as a `[]anthropic.BetaTool` and your request as a `BetaMessageNewParams`, then read events through `runner.AllStreaming(ctx)`. One job remains yours: check tool input in the handler, because the runner doesn't validate it against the schema.